**`stop_reason.event_ids` in Claude Managed Agents**

`stop_reason.event_ids` lists the custom-tool-use events that are waiting for an answer when a Claude Managed Agents session idles with `stop_reason.type == "requires_action"`. The Claude Cookbook's MongoDB Atlas fraud-review loop, written with the Python SDK, saves every `agent.custom_tool_use` event in a `pending` dict keyed by `ev.id`. It then uses each listed ID to retrieve the matching call, with its tool name and input. In the code, `stop` is the idle event's `stop_reason`.

```python
for event_id in stop.event_ids or []:
    call = pending.get(event_id)
```